**Q: Claude API usage by dimension: can I sort by request count, lowest first?**

Yes. Two query parameters control row order on the beta endpoint `GET /v1/organizations/analytics/usage`. `order_by` picks what to sort on and accepts `output_tokens`, `requests`, `time`, `total_tokens` or `uncached_input_tokens`. Its default is `total_tokens`. `order` picks the direction, `asc` or `desc`, and its default is `desc`. With neither set, the rows with the most total tokens come first. For the fewest requests first, set both:

```
GET /v1/organizations/analytics/usage?starting_at=2026-03-01T00:00:00Z&group_by[]=workspace_id&order_by=requests&order=asc
```

The `time` value only takes effect when `time_bucket_width` is set. You need a `read:analytics` key or an Admin API key, and organizations with HIPAA readiness enabled receive a 400 error.